Customers of a bicycle shop often paste product links into its support chat, which runs on a Managed Agents agent on Amazon Bedrock. Oskar, the contractor who looks after it, needs to find out whether the agent may open those pasted links.

The `anthropic_beta_bedrock_agent` data source in the Anthropic Terraform provider reports this at `tools.agent_toolset_20260401.configs.web_fetch.url_sources.user_input`. The attribute says whether URLs in the text of user messages may be fetched. It has just two read-only variants, `all` and `none`. When `user_input` is not set it is null, which allows those URLs.

Oskar will find no list of tools there. The neighbouring attribute `server_tool_results`, which covers URLs from `web_search` and `web_fetch` results, has four variants: `all`, `none`, `except` and `only`. The last two carry `tools` lists, and `user_input` has neither of them.